Whether an organization works through the Claude API, Claude Platform on AWS, or Claude Models on Google Cloud (Anthropic managed), it must have the Compliance API turned on before its tools can list or answer Safety Cases from Anthropic. That is step one, on all three platforms, for reaching the Safety Cases API, which each of them offers in beta. The API falls under Enterprise Frontier Safeguards, also a beta offering, whose availability is governed by the organization's agreement with Anthropic.